**Choosing where unattended scheduled work runs**

Automation that must fire with nobody keeping a Claude Code session open doesn't suit `/loop` or other session-scoped tasks. If it should run locally on your own machine, use Desktop scheduled tasks. If it belongs in CI, give a GitHub Actions workflow a `schedule` trigger. And for work that should execute in the cloud, started by a schedule, an API call or a GitHub event, the fit is cloud scheduled tasks.